**Q: Python Agent SDK, `query()` run failed. Where do I find the reason?**

Read the `subtype` field of the result message while you are still inside the message loop. A successful run in the Claude Agent SDK has the subtype `success`, and a failed one carries a value such as `error_during_execution`. A single-shot `query()` raises after it yields an error result, so inspect the message in the loop and keep the loop in a try block:

```python
import asyncio
from claude_agent_sdk import query, ResultMessage


async def main():
    try:
        async for message in query(prompt="Find and run the appropriate database query"):
            if isinstance(message, ResultMessage):
                if message.subtype == "success":
                    print(message.result)
                else:
                    print(f"Run failed with subtype: {message.subtype}")
    except Exception as error:
        print(f"Session ended with an error: {error}")


asyncio.run(main())
```

In TypeScript, test `message.type === "result"` and then read `message.subtype`.